**Walkthrough: tuning the Claude Code terminal for one developer**

Maya wants Claude Code to suit her daily terminal work. Her changes land in two files: user settings at `~/.claude/settings.json` and the global config at `~/.claude.json`.

She starts with shell commands. She prefers PowerShell for the commands she types with the `!` prefix, and `defaultShell` makes that choice between Bash and PowerShell. Her builds print long logs, so she looks at `bashOutputMaxChars`, which controls how much output from a successful command Claude receives inline. Those two keys are valid in any settings file. A third, `bashEditDiffEnabled`, keeps a record of the files that changed during a Bash command in every permission mode, and it is allowed only in user or managed (organization-deployed) settings. Her user file can hold all three.

Display is next. `axScreenReader` produces screen-reader friendly output and, like `bashEditDiffEnabled`, fits only user or managed settings. To stop seeing the session recap when she comes back to the terminal, she uses `awaySummaryEnabled`, which any settings file accepts. The notices from her organization that appear at startup come from `companyAnnouncements`, another key with any-file scope.

Copying is where she switches files. Text she selects with the mouse in fullscreen rendering and agent view is copied automatically, and `copyOnSelect` turns that off. She also wants `/copy` to skip its picker and take the whole response, which is the job of `copyFullResponse`. Claude Code keeps both keys in `~/.claude.json` and not in a settings.json file.